**`MCP_WEBHOOK_PUBLIC_ADDRESS` is set, but the MCP Inspector isn't using it. What can override or reject it?**

Check the value first. This variable holds the public base URL of the MCP Inspector's Events webhook receiver, and the web backend ignores it with a warning when it is not an absolute `http(s)` URL or when it carries credentials, a query string or a fragment. A bare `tunnel.example.com` fails that test, and so does `https://tunnel.example.com?key=1`.

Next, look for the two other ways to set the address. The web-only flag `--webhook-public-address` wins over the variable:

```bash
mcp-inspector --web --webhook-public-address https://tunnel.example.com
```

Finally, **Client Settings → Webhook receiver** can change the address, and that change lasts for the life of the process.